A monthly job that collects Claude's batched answers 30 or 31 days after submitting the requests comes too late. The answers can be retrieved for 29 days, and the clock starts at batch creation. Moving the collection step earlier, for instance to right after processing ends, avoids the problem. This 29-day availability period applies to results of the Message Batches API, which processes Claude Messages API requests asynchronously.